Olu manages tools for a newsroom. His model list is a plain row of identifiers, and he wants to adjust how one model appears in the menu while leaving the rest alone.

In Claude Desktop on third-party (3P), each entry of `inferenceModels`, the key that lists the picker's models, is either a model ID string or an object. In an object, `name` holds the model ID and every other field is optional. The optional fields that change how the picker shows the model are `labelOverride`, `supports1m`, `prefer1m`, `behavesAs`, and `supportsFastMode`. Olu keeps one entry as a string and turns the other into an object, where `newsroom-route-b` is an alias on his gateway:

```json
{
  "inferenceModels": [
    "claude-sonnet-5",
    { "name": "newsroom-route-b", "labelOverride": "Research desk" }
  ]
}
```

Here `labelOverride` sets the display name for the alias.